**`drop_block_probe.py` inputs**

`drop_block_probe.py` uses two things from each capture, the request body and the `anthropic-beta` header, and reads nothing else. If the capture carries a credential, it prints a warning. The script replays recorded conversations to test preserved thinking, the check that binds `thinking` blocks to their preceding conversation on models such as Claude Haiku 5.5. It works only with the first-party Claude API and cannot replay captures taken on Amazon Bedrock or Google Cloud Vertex AI.